# Tool discovery in the Model Context Protocol

The Model Context Protocol (MCP) connects an AI application, called the host, to servers, which are programs that provide context. The host creates one MCP client for each server. Before a client uses a server's tools, it can learn which ones exist by sending a `tools/list` request. This passage describes that exchange in protocol version `2026-07-28`.

The request is small. It needs no parameters of its own, only the standard `_meta` fields that travel with every MCP request. A client that pages through results can add the optional `cursor` parameter.

```json
{
  "jsonrpc": "2.0",
  "id": 2,
  "method": "tools/list",
  "params": {
    "_meta": {
      "io.modelcontextprotocol/protocolVersion": "2026-07-28",
      "io.modelcontextprotocol/clientInfo": {
        "name": "example-client",
        "version": "1.0.0"
      },
      "io.modelcontextprotocol/clientCapabilities": {
        "elicitation": {}
      }
    }
  }
}
```

The server answers with a `tools` array. Because the result is an array, one server can offer several tools at once and keep each one distinct. The key fields of a tool object are `name`, `title`, `description` and `inputSchema`. Two of them are prose, and they do different jobs. The `title` is a display name meant for people, such as "Weather Information", which a client can show in its interface. The `description` explains in detail what the tool does and when it should be used.

Alongside the array, the result carries `"resultType": "complete"` and two fields that govern caching. The `ttlMs` field is a freshness hint measured in milliseconds, so `"ttlMs": 300000` tells the client that the list can be cached for five minutes. The `cacheScope` field says who may reuse the response, with `"public"` as one example value. The complete rules for both fields belong to the caching utility in the MCP specification.